# Worked example: counting `tools/list` calls for an orchestrator

An orchestrator is an agent that spawns subagents to do parts of a task. Suppose one connects to 5 Model Context Protocol (MCP) servers and spawns 20 short-lived subagents. Each server's tools are fixed at build time. Clients discover those tools through the `tools/list` endpoint. The comparison follows SEP-2567 (created 2026-03-11, status Final), which removes MCP sessions.

## With sessions

Under the session model, `tools/list` was allowed to depend on the session. A database server, for instance, could expose `connect_database` and only show `query` and `list_tables` after that tool was called. A client therefore could not treat a list fetched in one session as valid in the next. Each new session had to fetch again, even for a server whose tool set never changes, which SEP-2567 calls the common case.

The host cannot skip the call for the static servers, because it has no way to know in advance which servers are session-scoped. The cost grows as `O(subagents × servers)`:

```
20 subagents × 5 servers = 100 calls to tools/list
```

All 100 calls happen although nothing has changed since the orchestrator first connected. SEP-2567 notes that for an orchestrator spawning many short-lived subagents, this overhead can exceed the protocol traffic of the actual tool calls.

## Without sessions

Once sessions are gone, the same workload is `O(servers)`. The orchestrator fetches each server's list once, and every subagent reuses the cached result:

```
5 servers = 5 calls to tools/list
```

A subagent inherits its parent's cached lists at zero cost, so raising the number of subagents from 20 to 200 leaves this count at 5, where the session model would need 1,000 calls. Cached lists are still invalidated on an explicit signal from the server, which SEP-2549 specifies.